**Q: With several tabs open, my understanding is that a keypress or hover from Claude's browser toolset lands on whichever tab is active unless I say otherwise. Have I got that right?**

You have. In the Claude Messages API browser toolset, the inputs for `hold_key`, `hover`, `javascript_exec` and `key` all accept a `tab_id` field that names the tab to act on. The field is optional, typed as a string or null, and when it is omitted the action goes to the active tab. An input of `{ "text": "Escape" }` for the `key` action therefore presses Escape in the active tab. Supplying `tab_id` directs a held key, a hover, a script or a keypress to a specific tab instead.